**`tool_result` messages in MCP sampling**

A `tool_result` block carries a tool's output back to the language model during sampling, the Model Context Protocol (MCP) feature through which a server requests an LLM completion via the client. A user message that contains any block with `type: "tool_result"` MUST contain only tool results. Text, image and audio blocks are not allowed beside them in the same message. Sampling is deprecated as of protocol version 2026-07-28: new implementations SHOULD NOT adopt it, and existing ones SHOULD migrate to integrating directly with LLM provider APIs.